Google Cloud (Anthropic managed) exposes the beta Claude API call for creating a telemetry destination under `claude.googleapis.com`, with the project taken from `$ANTHROPIC_GOOGLE_CLOUD_PROJECT`. A telemetry destination is the OpenTelemetry collector that receives an organization's spans. Authorization uses a bearer token printed by `gcloud`.

```bash
curl https://claude.googleapis.com/v1/projects/$ANTHROPIC_GOOGLE_CLOUD_PROJECT/locations/global/claudeOrganization/invoke/v1/organizations/telemetry_destinations \
    -H 'Content-Type: application/json' \
    -H 'anthropic-version: 2026-10-21' \
    -H "Authorization: Bearer $(gcloud auth application-default print-access-token)" \
    -d '{
          "endpoint_url": "https://gateway.example.com",
          "workspaces": {
            "type": "all"
          }
        }'
```